Every month a marketing coordinator exports results from each platform, types them into a dashboard and writes up what moved, leaving little time to discuss why. Airtree's marketing team shortened this job with Claude Cowork. Partner Jackie Vullinghs told Anthropic that the venture firm's marketers give Cowork CSVs of results from their platforms. Those files are used to populate the reporting dashboard and to share a summary of key insights, such as month-over-month comparisons, for the team to discuss. Airtree reported a saving of two hours a month on reporting. Vullinghs said the team spends less time creating reports and more time analyzing insights and exploring how to iterate on and improve its strategy.